Twenty to twenty-five minutes of investigation form the longest block in this science lesson plan for grades 6–8. A launch phenomenon of 5–10 minutes comes before it. After it come 15 minutes of argumentation discussion, 10 minutes for a written Claim-Evidence-Reasoning explanation, 5–10 minutes of model revision and a 5-minute formative check. The six phases and their timings are set by the science reference of `k12-lesson-plan-creation`, one of the skills Anthropic includes with Claude for Teachers.